**Q: Writing the rollout ticket for Claude Platform MCP tunnels. Last checkbox is "install Anthropic Helm chart on Kubernetes." Anything after that?**

Add one more checkbox for actually using the tunnel. The Anthropic Helm chart installs the tunnel stack as a single Deployment and attaches it to your tunnel. The usage step follows: attach a tunneled upstream MCP server (one of the servers behind a route in `gateway.config.routes`) to a Managed Agent or to the Messages API.

That step doubles as the end-to-end check from Anthropic's side. With the sample MCP server, use `https://echo.<your-tunnel-domain>/mcp` in a Managed Agent session or a Messages API request.

Your ticket also needs a checkbox at the very top. MCP tunnels on Claude Platform are a research preview, and you have to request access to try them.